An operations analyst finds a file mentioned in a conversation and wants to learn what it is before pulling the whole thing down. Depending on what she sees, she may download it or remove it. She is working through Anthropic's Compliance API.

Three endpoints handle a file referenced in chat messages, all keyed by `claude_file_id`:

```
GET    /v1/compliance/apps/chats/files/{claude_file_id}
GET    /v1/compliance/apps/chats/files/{claude_file_id}/content
DELETE /v1/compliance/apps/chats/files/{claude_file_id}
```

The first retrieves the file's metadata and does not download its content, which suits her first look. The second, the sibling `/content` endpoint, downloads the binary content. The third permanently deletes that specific file. Deletion is a destructive operation that cannot be undone, so if she wants to keep a copy of the bytes, she calls `/content` before she sends the `DELETE`. Metadata and deletion share one path, and only the HTTP method separates them.